**I'm designing a table to store who asked for each connector in our Claude Enterprise organization. Which columns should I plan for?**

Plan for eight. Each entry in the `data` array returned by List Connector Request Requesters, part of the Claude API's beta Connectors API, has these fields:

- `actor`: the member who asked
- `created_at`: when they asked
- `directory_connector_id`: the connector's directory ID
- `resolution_id`: the decision that answered the request
- `resolved_at`: when it was decided
- `resolved_by`: who decided
- `status`: `pending`, `approved` or `denied`
- `type`: the object type

Make `resolution_id`, `resolved_at` and `resolved_by` nullable. Avoid a unique key on the member, since someone who asked again after a decision has one entry per request. Calls need the header `anthropic-beta: ce-connectors-2026-09-16`, and the API is unavailable with HIPAA readiness enabled.